A city transit team wants its Model Context Protocol (MCP) server published at `https://api.example.com/transit`. They updated the server URL setting, yet their handler still listens at `/mcp`.

When the deployed URL's path isn't `/mcp`, the route has to change along with the URL. In the MCP authorization tutorial's example servers (protocol revision 2026-07-28), the place to edit depends on the SDK language:

- **TypeScript**: change the path given to `app.all`.
- **Python**: change the `streamable_http_path` argument of `mcp.run`.
- **C#**: no separate edit is needed, because the example takes the route from the URL.

The C# example derives it like this:

```csharp
var mcpServerUrl = "https://api.example.com/transit";
var mcpPath = new Uri(mcpServerUrl).AbsolutePath.TrimEnd('/');

app.MapMcp(mcpPath).RequireAuthorization("mcp:tools");
```

In every language, the server URL must be the exact `https` URL that clients connect to.